**I assumed every `meeting_assistant_updated` record about an outside guest would name that guest. Some of mine have no `trusted_guest_id`. Is that a bug?**

No, that is expected. In the compliance activity feed (`GET /v1/compliance/activities`), a `meeting_assistant_updated` activity records changes involving the Claude Meetings assistant, and `trusted_guest_id` is set only for two actions: `guest_trusted` and `guest_trust_removed`. Those cover the assistant being told whether to treat an external guest as a colleague in the meeting.

Even with those actions, the field is absent when the guest has no lasting ID. Someone who joined by phone is one such case. When the value is present, it is the guest's tagged ID, the same one found on `meeting_trusted_guest_added` activities, so you can match the records by it.